**Looking in Slack for a setting that lives elsewhere**

Felix, an office manager, wants Claude to reach his document storage when he messages it in Slack. He spends twenty minutes in Slack's preferences looking for a place to sign in to the service and finds nothing.

Slack has no connector settings of its own. Connectors, which give Claude access to outside services, are set up and authenticated on claude.ai, including the ones used with Claude Tag (Claude in Slack).

Felix should go to https://claude.ai/customize/connectors/yours and check that the connector is there and doesn't ask him to connect it. A one-to-one DM runs on his own claude.ai account and uses that account's connectors. After connecting it, he sends Claude a new top-level direct message, since existing DM threads keep the connectors they started with. For a channel, he can ask his admin to add a connection for the service.